A paralegal imported his case-notes project into Claude Desktop on third-party (3P), which runs on his organization's own inference provider. He has been pasting file text into messages by hand, because Claude in Chat can't read the folder that came with the project. Adding the folder again fixes that:

1. Open the imported project's page.
2. Click **Add** next to **Folder**. If the menu shows **Choose a folder**, select it.
3. Under **Recent**, find the project's folder. It is dimmed and can't be selected, so note the path shown under its name.
4. Select **Choose a different folder**, go to that path in the folder dialog, and select the folder.
5. Start a new conversation in the project.

Claude can read the folder's files in that new conversation.